A ferry operator's timetable agent is driven from servers with fixed public addresses that the company controls. A developer suggests refusing Claude requests from anywhere else, while a colleague points out that a reporting job runs from a second site nobody has listed.

Anthropic's security recommendations for Claude Managed Agents (beta) include an organization IP allowlist, which limits the IP addresses that the organization's requests can come from. An organization admin sets it up, and it is optional. It is worth considering when two conditions hold: you use the first-party Claude API, and your organization's requests come from fixed public IP addresses that you control.

The colleague's concern is valid, because addresses you miss can be locked out. The team collects the second site's address before asking the admin to create the list.